**Claude artifacts as a starting point for routine deliverables**

An artifact is an output made with Claude, such as a document, deck, design, dashboard, or prototype, that appears in a dedicated window beside the conversation and stays editable. It can be the starting point for a deliverable that a person usually builds by hand, including a status doc, a team deck, or a one-pager. Claude Docs makes the doc, Claude Slides makes the deck, and Claude Design makes visual work such as one-pagers. Those three experiences need a paid plan, and on Team and Enterprise an admin must have turned them on.